**Got an idle event from a Claude Managed Agents session. One-liner in Java to tell "waiting on me" from "I can stop reading"?**

```java
event.asSessionStatusIdle().stopReason().isRequiresAction()
```

`true` means the stop reason is `requires_action`: the session is idle because it is waiting on your client, for example for a decision on a paused tool call, so keep streaming. `false` means the stream loop can `break`.

With the Anthropic Java SDK, check the event's variant first and then negate the test:

```java
if (event.isSessionStatusIdle()) {
    if (!event.asSessionStatusIdle().stopReason().isRequiresAction()) break;
}
```

Here `event` comes from iterating the stream returned by `client.beta().sessions().events().streamStreaming(session.id())`, a form that needs SDK 3.3.0 or newer. An unconditional `break` on idle would leave the loop while the session still needs something from you.